**The type of `amount` in Admin Cost API results**

The `amount` field in results from `cost_report`, the Cost API endpoint of Anthropic's Admin API, may arrive as a string. Before adding it to a sum, the Claude Cookbook's Python example checks the type and converts a string with `float(amount)`. If the conversion raises `ValueError` or `TypeError`, the value becomes 0. A missing field also defaults to 0. In this code, `result` is one entry of a time bucket's `results` list:

```python
amount = result.get("amount", 0)
if isinstance(amount, str):
    try:
        amount = float(amount)
    except (ValueError, TypeError):
        amount = 0
bucket_cost += amount
```